A museum network's lone systems engineer pushes a filtering agent to staff laptops, but curators keep switching machines, and each new one goes unchecked until he gets to it.

Inference hooks, a Claude Enterprise feature, move the check off the devices. Anthropic's servers run the hook after a request has left the client and before the model starts, sending it to the organization's AI security server (an HTTPS service the organization or its security vendor operates) for an allow or deny verdict. Since that point sits on Anthropic's side, every governed request gets the same treatment across all the Claude products in the organization, and user devices need nothing installed or deployed.

Uploads have narrower coverage. File checks, which are in beta, also execute on Anthropic's servers, yet they apply to only some uploads on claude.ai.